A dairy cooperative's developer is drafting a checklist for connecting Claude Enterprise to a milk-collection MCP server with TLS files that the co-op issues itself. For an MCP tunnel on Docker Compose, this is the "Your own server certificate" option, and the order is:

1. Create a self-signed root certificate authority (CA), dedicated to the tunnel.
2. Issue the server certificate directly from it.
3. With an Owner, add the CA to the tunnel.
4. Check the server certificate, and continue only if it passes.
5. Delete the `setup` service from `docker-compose.yaml`.
6. From the deployment directory, install the files:

```bash
sudo install -m 0600 -o 65532 -g 65532 /path/to/tls.crt /path/to/tls.key data/
```

Skip steps 1 and 3 when a CA made for this option is already active on the tunnel, and use its `ca.crt`. A new CA would take one of the tunnel's two places.